When an application running in Chrome needs debugging, Claude can read its console messages, which come with source-mapped stack traces, and look through its network requests. Screenshots, DOM snapshots and JavaScript executed in the page context are available too. The Claude marketplace plugin that supplies this network analysis and debugging set is Chrome DevTools, also named Chrome DevTools MCP.